**Finding out who added a plugin version and how it arrived**

To learn when a version of an organization plugin or skill was added, who added it, and whether it came from a GitHub push or an upload, a Claude Team or Enterprise Owner looks at that item's page. The same place lists what the item connects to, along with its availability and group settings, for anything the organization uploaded or syncs. Reaching it takes one step in **Organization settings**: select the item's row on the **Plugins** page or on the **Inventory** tab of **Plugins & skills**.